**`claude://code/new` links with `ssh_host` in Claude Desktop**

A `claude://code/new` link that sets the `ssh_host` parameter is called an SSH link. Opening one brings up Claude Desktop's page for starting a new session on the host named in `ssh_host`. The session is an SSH session, meaning that Claude Code runs on the remote machine. SSH links work only in Claude Desktop v2.110.0 or later, and Desktop asks for the user's confirmation before selecting the connection.

```text
claude://code/new?ssh_host=build.example.com
```